**Q: I've reconnected and pulled all the thread events. Which calls do I care about? Also, some seem to show up twice.**

Two groups matter when you reconnect to a Claude Managed Agents session with async tools (beta, header `managed-agents-2026-04-01`): the custom tool calls, and the calls whose `evaluated_permission` is `ask`. The field is named `evaluatedPermission` in Java and PHP, and `EvaluatedPermission` in C# and Go.

The duplicates are expected. The primary thread also lists the calls of its subagents, so reading every thread can show you a subagent's call in two places. Keep one entry for each call. The resulting list holds candidates, which you then filter to remove calls that are already answered or that need no answer.